The `architecture-author` skill, part of the incident.io plugin for Claude, writes and maintains architecture docs. These are the documents that say what each system is, where it runs and what it depends on. They also record the real names of things, such as cloud projects, clusters, namespaces and hostnames.